**The `phases` list in a workflow's `meta` block**

`phases` is an optional list in the `meta` block of a Claude Code dynamic workflow script. It corresponds to the `phase()` calls in the JavaScript body, each of which groups the following agents under a title in the progress view. If you list `phases`, give every entry exactly the title you pass to `phase()`. For a body that calls `phase('Audit')`, the entry's title is `Audit`. A `phase()` title that has no entry gets a progress group of its own.